**What `/plugin install <git address>` does with one plugin or several**

`/plugin install` followed by a git repository address, run in a Claude Code terminal session on v2.1.337 or later, depends on what the repository contains. For a repository holding one plugin, Claude Code installs it at user scope, which enables it for you in every project on the machine, and runs `/reload-plugins`. There is no confirmation step, so read the source beforehand. For a repository holding several plugins, Claude Code shows their names, and you install the one you want:

```text
/plugin install <plugin>@<marketplace>
```